To set a per-question price for a wine-pairing service, its founder builds a spreadsheet. He counts only the sentences diners read and treats the model's reasoning and its cellar-stock lookup as free plumbing. The service uses Claude Opus 4.5 with thinking and one tool.

His spreadsheet undercounts. A tool use cycle on the Claude API has a turn in which Claude requests the tool and a turn in which it answers the `tool_result`. On both turns, every output component is billed as output tokens: thinking, text and the tool use request alike. Every input and output component also occupies the context window, including the tools configuration, the user message, the returned thinking block and the tool result.

For real figures, he should read the `usage` field, which reports what each request consumed, and add up both requests for one diner's question.